A report at a farm-sensor startup lists each employee's Claude spend against their ceiling, and a few lines come out as "1200 of None". The developer suspects missing data.

Nothing is missing. In the Spend Limits API for Claude Enterprise organizations, a null `amount` means that the member has no cap. This Python SDK loop handles it, and it also confirms the scope type before reading `user_id`:

```python
client = anthropic.Anthropic()

effective_limits = client.beta.organization.spend_limits.effective.list(
    user_ids=["user_01AbCdEfGh"], period=["monthly"]
)

for effective_limit in effective_limits:
    scope = effective_limit.scope
    if scope.type == "user":
        amount = effective_limit.amount or "unlimited"
        print(f"{scope.user_id}: {effective_limit.period_to_date_spend} of {amount}")
```

The fallback replaces only the null case. An `amount` of `"0"` is different and means included usage only. Amounts are strings in minor units, such as cents, and the call needs an Enterprise Admin API key with `read:spend_limits`.